Omar reopened a habit tracker that he had started in a Claude chat in August 2026 and never published. Each time he tests it, the save fails, and he has been hunting for a bug in the code.

The cause may be the tool's age. Claude artifacts made in a chat before September 16, 2026 are legacy artifacts, and in those, storage works only after publishing. While Omar builds and tests an unpublished legacy artifact, storage operations won't succeed.

He has two ways forward. Legacy artifacts can still be published, so he can publish this one and test saving afterward. He can also ask Claude for a new artifact, since new artifacts don't need to be published to store data. Either way, storage requires a Pro, Max, Ultra, Team, or Enterprise plan, on Claude on the web or Claude Desktop. Unpublishing a legacy artifact later permanently deletes its stored data.